**Where to Look: A Guide to Claude Team Plan Billing Questions**

For a Claude Team plan purchased directly on the web, billing information lives in several places. Start from the question you have.

**"What kind of document is this?"** It is one of four. A subscription invoice covers the seats at the start of a billing cycle. A seat change invoice covers members added or seats upgraded mid-cycle. A usage credit receipt covers one purchase of usage credits. A credit note covers a partial refund of an invoice already issued.

**"I need a downloaded copy of an invoice."** Ask an organization owner. The owner finds the Invoices section of the organization's account, clicks "View" next to the right invoice, and clicks "Download invoice" in the Stripe tab that opens. Any invoice can be retrieved this way.

**"What should we expect to pay?"** Organization settings > Billing displays a Projected total. Treat it as a pre-tax number: tax is not part of it, so the total on the invoice will be larger.

**"What determines the tax?"** Anthropic calculates it from the organization's billing address.

**"How much do we have in monthly API credits, and when do they expire?"** Go to the Claude Console. In the Console organization linked to your team, Settings > Billing lists all credits, each with its amount and expiry date. That API usage is never charged to the Claude plan.